# `Claude Code did not run this command`

`Claude Code did not run this command` is a runtime message reporting that a command wasn't executed. The phrase is followed by a colon, and the text after that colon gives the reason. Read the reason first, and if it names a fix, follow that fix. The message is handled the same way in the Claude Code CLI, the Desktop app and cloud sessions.